Teams building on AWS, Google Cloud, or Microsoft can reach Anthropic's December 21, 2026 models through those clouds as well as through the Claude API. AWS users have Amazon Bedrock (`bedrock-runtime`) and Claude Platform on AWS. Google Cloud users have Claude Models on Google Cloud in its Anthropic managed and Google managed forms. Microsoft users have Claude in Microsoft Foundry. Every one of these carries both Claude Opus 5.6 and Claude Sonnet 5.6.